An inherited setup script at a car-dealership chat vendor reads a secret from the environment, and nobody left a note on where it comes from. The developer guesses it is the company's Anthropic API key. The vendor serves Claude to dealerships through Amazon Bedrock.

The value comes from AWS. Under Enterprise Frontier Safeguards (EFS), a platform links each end customer's Bedrock project to a user profile, which identifies that customer to Anthropic, and the link call needs an application token issued for that project:

```bash
aws bedrock start-trusted-access-program-project-application \
  --program-identifier anthropic-efs \
  --project-identifier "$PROJECT_ID" \
  --region us-east-1
```

The response contains `applicationToken`, which the developer stores in the `APPLICATION_TOKEN` environment variable for the script to read. A new token is requested for the dealership's project, and it lasts about an hour, so the link call should follow within that time.